Two colleagues at a retail chain disagree about bringing Claude into Word and Excel. Tomás wants staff to log in with the Claude accounts they have. Ingrid, who manages the cloud platform, wants requests to pass through the company's existing cloud provider.

Claude for M365 supports either plan through its two deployment modes. In Anthropic first-party mode, users sign in with their Claude accounts, and requests go directly to Claude. In third-party platform mode, requests route through Amazon Bedrock, Google Cloud Vertex AI, Microsoft Foundry, or an LLM gateway.

The choice affects reporting as well. Claude's usage analytics and spend tracking apply to direct Claude account sign-in, while third-party deployments track usage and spend through the cloud provider's billing console and the gateway's logging. Each mode has its own architecture diagram in Anthropic's Trust Center, which the pair should review before rollout.